# `/iq/` and `/zra/` Compared in the Zoom Revenue Accelerator API

The Zoom Revenue Accelerator API lists many operations twice. Within its Accounts and Conversations tags, all `/iq/` endpoints are marked deprecated, and a non-deprecated `/zra/` endpoint exists for every one of them. The endpoint inventory in the partner-built Zoom plugin for Claude (repository anthropics/knowledge-work-plugins) shows both forms, each with its own operation ID, the name that the OpenAPI document gives the operation.

| Task | Deprecated | Current | Current operation ID |
|---|---|---|---|
| Get account indicators settings | GET `/iq/settings/indicators` | GET `/zra/settings/indicators` | `accountIndicatorsSettings` |
| List conversations | GET `/iq/conversations` | GET `/zra/conversations` | `listAllConversations` |
| Get conversation information | GET `/iq/conversations/{conversationId}` | GET `/zra/conversations/{conversationId}` | `getConversationDetail` |
| Delete a conversation by ID | DELETE `/iq/conversations/{conversationId}` | DELETE `/zra/conversations/{conversationId}` | `deleteConversationById` |
| Update a conversation's host ID | PATCH `/iq/conversations/{conversationId}/update_host` | PATCH `/zra/conversations/{conversationId}/update_host` | `UpdateConversationhostid2NewHostidByConversationId` |
| Get a user's playlist | GET `/iq/users/{userId}/conversations/playlists` | GET `/zra/users/{userId}/conversations/playlists` | `getUserPlaylists` |

In every row the HTTP method and the rest of the path stay the same, and only the prefix differs. Operation IDs follow no single renaming rule. The deprecated `listConversationsDeprecated` corresponds to `listAllConversations`, `getConversationInfoDeprecated` corresponds to `getConversationDetail`, and `getUserPlaylistDeprecated` corresponds to `getUserPlaylists`.

The duplication shapes how the API's size should be read. According to the Zoom plugin's inventory, the API has 75 operations, 51 path templates and 6 tags. Conversations is the largest tag with 34 operations, followed by Teams with 18, CRM with 12, Deals with 8, Accounts with 2 and ScheduleMeetings with 1. Both Accounts operations appear in the first row of the table above, and half of the Conversations operations are deprecated `/iq/` entries.